Consulting the advisor of a Claude Managed Agents session produces a webhook, and it shares its type with a different occurrence: the coordinator of a multiagent session opening a thread for a subagent. A log line such as "subagent started" would be wrong for the advisor case. The `data.type` that covers both situations is `session.thread_created`.